# Worked example: adding a private MCP server to one project in Claude Code

A developer wants to try Stripe's MCP (Model Context Protocol) server with Claude Code in a single repository. An MCP server connects Claude Code to an external tool or API. The setup is an experiment, so teammates don't need it yet. Experimental configurations are one of the cases that local scope is meant for, along with personal development servers and servers whose credentials should stay out of version control.

From `/path/to/your/project`, the developer runs:

```bash
claude mcp add --transport http stripe https://mcp.stripe.com
```

No scope flag is needed, because local scope is the default. This explicit form does the same thing:

```bash
claude mcp add --transport http stripe --scope local https://mcp.stripe.com
```

Claude Code writes the server into the current project's entry in `~/.claude.json`:

```json
{
  "projects": {
    "/path/to/your/project": {
      "mcpServers": {
        "stripe": {
          "type": "http",
          "url": "https://mcp.stripe.com"
        }
      }
    }
  }
}
```

The project path is the key under `projects`. The `stripe` server loads when the developer works in that project, it doesn't load in other projects, and it stays private to the developer.

Wanting to check the result, the developer first opens `.claude/settings.local.json` inside the repository and finds no `stripe` entry. The word "local" means two different things here. General local settings live in `.claude/settings.local.json` in the project directory, while local-scoped MCP servers live in `~/.claude.json` in the home directory.